Rollout day for Claude Enterprise is on the calendar, and Gareth, the IT administrator, has a whiteboard full of unsorted questions from department heads and finance. He can't tell which ones really need an answer before launch, and nothing is written down in a form he could hand to anyone.

Claude Academy's course "Deploying Claude Enterprise with confidence: The five decisions that shape your rollout" gives him a structure. It has an organization make five decisions that shape how Claude works for it: Structure & Identity, Access, Governance, Spend and Visibility. Those decisions are recorded in a rollout plan that the organization keeps. The course runs 2.5 hours, with 14 lessons and 1 quiz. Gareth can find it at academy.claude.com/all, sort his whiteboard under the five headings, and finish with a written plan.